**Two ways to carry text in the Model Context Protocol (MCP)**

The MCP schema, version 2026-07-28, defines two types whose names are easy to confuse: `TextContent` and `TextResourceContents`. Each has a required string field called `text`, but they describe different things.

`TextContent` is text provided to or from an LLM. It is one of the members of the `ContentBlock` union, alongside `ImageContent`, `AudioContent`, `ResourceLink` and `EmbeddedResource`. Two fields are mandatory: `type`, whose value is always `"text"`, and `text`, the text content of the message. Two more may be added: `annotations`, an `Annotations` object meant for the client, and `_meta`, a `MetaObject`. With the optional fields left off, the object is very small:

```json
{
  "type": "text",
  "text": "Tool result text"
}
```

`TextResourceContents` holds the text of a resource, which is an item identified by a URI. Its required fields are `uri`, the URI of the resource, and `text`. A sender can also include `mimeType`, when the MIME type of the resource is known, and `_meta`. Unlike `TextContent`, it declares no `type` field.

One restriction applies to the resource form. The `text` of a `TextResourceContents` object must only be set if the item can actually be represented as text. Binary data belongs in the sibling type `BlobResourceContents`, which carries it in a `blob` field as a base64-encoded string. A plain text file therefore fits `TextResourceContents`, while a PNG image file is described with `BlobResourceContents`.